The ICE Data Services plugin for Claude can look up bond reference data in addition to querying trades. Its Claude marketplace listing gives two examples of what the reference data includes: coupon details and maturity dates. This lookup is one half of the plugin's stated purpose, which is to analyze U.S. fixed income trade and reference data.